`str_replace` is the Claude API memory tool command for swapping text inside a file. It takes `path`, `old_str` (the text to find) and `new_str` (the replacement).

```json
{
  "command": "str_replace",
  "path": "/memories/preferences.txt",
  "old_str": "Favorite color: blue",
  "new_str": "Favorite color: green"
}
```

`new_str` is optional: without it, `old_str` is removed and nothing takes its place. After a successful edit, your client-side handler returns `"The memory file has been edited."` and then a snippet of the edited file with line numbers.